`authorization_token` is the field that carries an OAuth access token in the MCP connector, a beta feature that links the Claude Messages API to remote Model Context Protocol (MCP) servers. The field sits inside the server's own entry in the `mcp_servers` array, next to `type`, `url` and `name`:

```json
{
  "mcp_servers": [
    {
      "type": "url",
      "url": "https://example-server.modelcontextprotocol.io/sse",
      "name": "authenticated-server",
      "authorization_token": "YOUR_ACCESS_TOKEN_HERE"
    }
  ]
}
```

Replace the placeholder with a token obtained through the OAuth flow before the API call.